Deliberately unverified citations are the teaching device in one onboarding exercise of Anthropic's legal-clinic plugin for law school clinics. After running `/research-start "habitability defense to eviction in [state]"`, the student chooses a single statute from the resulting roadmap and describes how to confirm that it is current and applicable. The lesson is that the command gives a place to start, not a citation, and the research remains the student's work. This is the third practice exercise of the ramp skill in the anthropics/claude-for-legal repository.